Graham, a graduate student, gave Claude Code a hard data-cleaning task, closed his laptop lid and went to a seminar. Back at his desk, he wondered whether the nap had ruined the request.

Claude Code's automatic retries treat a connection broken by sleep like a dropped one and retry at the same points. When Claude had completed nothing yet, not even its thinking, the request is re-issued with exponential backoff. When thinking was finished but no text or tool call had started, it is re-issued up to two times in quick succession.

Graham can tell the cause from the wording on screen. After the retry label begins naming a specific reason, it shows `Connection lost while your computer was asleep`. If the turn ends in the gap between finished thinking and the first text or tool call, he sees `Your computer went to sleep before a response was produced`.